`org_invite_link_regenerated` is a Compliance API activity type meaning that an organization's invite link was regenerated, which invalidates the previous link. It belongs to a set of three invite-link types in the `GET /v1/compliance/activities` feed. `org_invite_link_generated` records that an organization invite link was generated, and `org_invite_link_disabled` records that the link was disabled.